A platform architect at an insurance software vendor works in a huge repository full of images, stylesheets and settings files. She wants AI help with speed without wasting effort on those files, and she keeps seeing the same slow patterns in many services.

For large codebases, Anthropic's article "Optimize code performance quickly," published October 6, 2025, gives two pieces of guidance about Claude Code, its agentic terminal coding tool. First, focus on critical paths by running it inside performance-critical directories such as `api/` or `core/`, which avoids analyzing static assets or configuration files that don't affect performance. Second, apply systematic patterns: the article says Claude Code identifies recurring inefficiencies and suggests architectural improvements that address several bottlenecks at once. Its examples are connection pooling (reusing database connections), strategic caching and optimized database query patterns.